Who runs the model, who processes the inference data, and who manages rate limits and quotas? When the answer to all three questions is AWS, the offering is Amazon Bedrock, whether it is reached through `bedrock-mantle` or `bedrock-runtime`. When Anthropic is the answer each time, even though access goes through an AWS account, the offering is Claude Platform on AWS.